The `claude plugin` commands gained two messages in Claude Code 2.1.295. `claude plugin install`, `enable`, `disable` and `marketplace add` now warn when the settings file they write to does not load. `claude plugin validate` gives advice when a plugin's README has no install line: it prints the line to paste and never changes the exit code, even with `--strict`.

```bash
claude plugin validate --strict
```